Workspace roles on Claude Platform include four that can be assigned to organization users and developers: Workspace Admin, Workspace Developer, Workspace Limited Developer and Workspace User. A workspace is a division of an organization's API usage, such as one for a team or project. A fifth role, Workspace Billing, cannot be assigned manually. A member inherits it by holding the `billing` role at the organization level.